Back from a week of leave, warehouse operations lead Tomás wants to catch up. First he needs to know what happened in the chat room for shipping, and later he wants one overview of the rooms for shipping, returns and purchasing together.

The Slack plugin for Claude Code has a separate command for each need. `/slack:summarize-channel <channel-name>` takes one channel name and summarizes recent activity in that single Slack channel. `/slack:channel-digest <channel1, channel2, ...>` takes a comma-separated list of names and returns a digest of recent activity across all of those channels. With his own channel names, Tomás would type:

```
/slack:summarize-channel shipping
/slack:channel-digest shipping, returns, purchasing
```

The choice depends on how many channels he wants covered: one name goes to `summarize-channel`, and a list goes to `channel-digest`.